The network access setting of a Claude Tag environment gets the final say on requests that Bundles leave undecided. In an Anthropic-hosted environment, when Agent Proxy finds no domain entry (allow or block rule) and no Bundle credential matching a request, the request proceeds only if this setting allows it. One kind of host never reaches the setting: a host that an allow entry limits to some methods or paths, for which the unmatched request is refused. Entries for `*` or limited only by port don't count as such limits. The Claude Tag API is in beta for Claude Enterprise organizations.